**Q: Which performance periods and portfolio details does a `/pre-meeting` doc show? And are returns net or gross?**

Portfolio Review, section 4 of the `/pre-meeting` template in Anthropic's Claude for Financial Advisors plugin, compares household performance with a blended benchmark over five periods: QTD (quarter to date), YTD (year to date), 1-year, 3-year and since inception. A third row shows the difference between them. Returns are labeled net of fees or gross of fees according to how the platform reports them. Below the table come top contributors and detractors, holdings by account with market value and share of the account, allocation versus target with the drift for each asset class, cash and flows, and gains: unrealized gain or loss by account and realized gain or loss for the period.